For a Google Doc that keeps changing and is needed across many Claude conversations, where it's added matters. Attached to a single chat, it stays as it was at the time of picking. The alternative refreshes the content from Drive periodically when the user opens the project, and shares the file with all of the project's chats. That alternative is adding the Google Drive file to a project's knowledge, which is possible only in a private project.